Dynamic filtering, available in the Claude API's web fetch tool from version `web_fetch_20260209` onward, has Claude run code over fetched content before it enters the context window. Four jobs benefit most: extracting specific sections from long documents, processing structured data from webpages, filtering relevant information from PDFs, and reducing token costs when documents are large. Claude 4.6 and later models and Claude Mythos Preview support it.